Deleting a Claude account is a permanent action. Once the deletion goes through, the user loses access to their conversations, projects, account information and other saved data. The account itself can't be recovered afterward. Anyone who wants to hold on to their Claude data needs to export it on web or desktop first, before starting the deletion.